**Test plan: catching oversized images before and at the Claude API**

An image pipeline for the Claude API can be checked in three layers. The Python function under test predicts the pre-padding size Claude processes. It accepts a size only if both sides, rounded up to multiples of 28, are within `max_edge` and the visual-token cost is within `max_tokens`. Otherwise it binary-searches for the widest size that passes, handling portrait images by swapping sides.

```python
import math

def resized_size(width, height, max_edge, max_tokens):
    def fits(w, h):
        return (math.ceil(w / 28) * 28 <= max_edge and math.ceil(h / 28) * 28 <= max_edge
                and math.ceil(w / 28) * math.ceil(h / 28) <= max_tokens)
    if fits(width, height):
        return width, height
    if height > width:
        h, w = resized_size(height, width, max_edge, max_tokens)
        return w, h
    aspect = width / height
    lo, hi = 1, width
    while lo + 1 < hi:
        mid = (lo + hi) // 2
        if fits(mid, max(round(mid / aspect), 1)):
            lo = mid
        else:
            hi = mid
    return lo, max(round(lo / aspect), 1)

assert resized_size(1920, 1080, 1568, 1568) == (1456, 819)
assert resized_size(1075, 1520, 1568, 1568) == (924, 1307)
assert resized_size(800, 600, 1568, 1568) == (800, 600)
```

**Layer 1: unit tests.** The assertions use standard-tier limits, which apply to models other than Claude 4.7 and later, and cover landscape, portrait and already-fitting input. A translated version must also round exact halves to even, as Python's `round()` and the API do.

**Layer 2: the request.** Put `"transformations": {"oversized_image": "error"}` on the image block. If the pipeline lets a too-large image through, the API answers with a 400 stating the size that fits, where it would otherwise resize silently.

**Layer 3: tool results.** For agents on `computer_toolset_20260801` or `browser_toolset_20260801`, an over-limit screenshot returned in a `tool_result` is rejected. Earlier computer tool versions downscale it, so a test that only looks for rejections misses the problem there. For any version, assert that screenshots are resized before sending and that coordinates are scaled back to the screen.